`client.files()` is the entry point to the Claude Files API in the Anthropic Java SDK. The Files API, which stores uploaded files so that messages can refer to them, is out of beta, so calls made through `client.files()` carry no beta header. This access path needs version 2.56.0 or later of the Java SDK.

```java
FileMetadata meta = client.files().upload(
    FileUploadParams.builder()
        .file(Paths.get("/path/to/doc.pdf"))
        .build());
```